Redrafting against an outdated policy creates divergence, so Anthropic's regulatory-legal plugin handles policy text according to how it arrives. A file prompts a question about whether it is approved and latest, with the reply noted for the reviewer. Pasted text is accepted with the reviewer note "Policy text was pasted directly; I assumed it was the current approved version. Confirm before applying." If no text arrives, Claude is told to request it, never reconstructing it from the gap tracker or a web search. These instructions belong to the `/policy-redraft` skill in anthropics/claude-for-legal.